Importing a personal GitHub access token for Claude Code can end in eight recorded outcomes in the Claude Compliance API feed (`GET /v1/compliance/activities`). Success is `"imported"` and failure is `"failed_internal"`. Five values are rejections: `"rejected_feature_disabled"`, `"rejected_invalid_credential"`, `"rejected_missing_repo_scope"`, `"rejected_tenant_not_ready"` and `"rejected_zdr_policy"`. The remaining value is `"unspecified"`. Code that sorts token imports by outcome reads these strings from the required `result` field of the `github_token_import` activity.